**Q: I'm writing my first Claude Code hook and want to inspect a file before Claude creates it. What does my script get to see?**

Match a `PreToolUse` hook, which runs before a tool call executes, on `Write`, the Claude Code tool that creates or overwrites a file. A command hook receives JSON on stdin, and its `tool_input` object has two string fields: `file_path`, the absolute path of the file to write, and `content`, the text going into it.

Claude Code expands `~` and relative paths before hooks run. On Windows the path uses backslashes, so normalize separators before comparing against something like `/src/`:

```json
{
  "hook_event_name": "PreToolUse",
  "tool_name": "Write",
  "tool_input": {
    "file_path": "C:\\project\\src\\index.ts",
    "content": "..."
  }
}
```